**Scope of the Manual mode review in Claude Desktop**

The Manual mode review in Claude Desktop 19.39161.1 or later has the inference provider check Claude's shell commands and the sub-agents that Claude starts in Claude tab sessions running in **Manual** mode. On Claude Platform on AWS, its scope includes the runs of a scheduled task and any chat where advanced file analysis is on. These cases are reviewed even where `autoModeEnabled` is `false`.